"Retention period" is the term that Enterprise Frontier Safeguards (EFS) uses for the limited number of days that Sealed Safety Data stays in a customer's own bucket after a request is sent. Its length is up to 28 days. Sealed Safety Data is made up of prompts, responses, and model reasoning, encrypted in Anthropic's format, and EFS requires the customer to hold it in a bucket in the customer's own cloud account. EFS is in beta and is available under the customer's agreement with Anthropic.